**Q: I already connected Google Drive and Gmail to Claude. Isn't Claude for Google Workspace just the same thing under a new name?**

No, they are two different things that work in opposite directions. The Google Workspace connectors in Claude apply while you chat at claude.ai: they let Claude search and reference your Drive, Gmail, and Calendar. Claude for Google Workspace is a beta extension (Pro, Max, Ultra, Team, and Enterprise plans) that brings Claude to the Google Docs, Sheets, or Slides file you are already in, as a sidebar that reads and edits that file. Use the connectors to pull Google content into a claude.ai conversation, and use the extension to work on the file in front of you.